**Q: In the Long-Horizon Coding Agent Demo, `make update-runtime-env` just merges changes into whatever the runtime already has, right? I added my new variable to `launch` only.**

A: It doesn't merge. In anthropics/riv2025-long-horizon-coding-agent-demo (now archived), this command replaces all environment variables on the AWS Bedrock AgentCore runtime:

```bash
make update-runtime-env
```

A variable that you add elsewhere but leave out of that Makefile target is silently wiped, so yours will disappear on the next update. The project's ONBOARDING.md guide says this behavior caused a cascade of failures, issues #5–#13, in which `CLAUDE_CODE_USE_BEDROCK=1` was wiped repeatedly. Its rule is to always add new variables to both the `launch` and `update-runtime-env` targets.